**Q: What do reviewers of the Anthropic SDK for Java look for when a pull request changes behavior or fixes a bug?**

REVIEW.md in anthropics/anthropic-sdk-java names three such problems to report as Important. The first is a behavior change that still applies when the PR's feature is switched off. The second is a behavior change that has no test that fails before the change and passes after it; a test that passes both ways doesn't meet that description. The third concerns duplicated code: a fix made to one copy of logic that exists more than once. When the same logic lives in several places in the repository and a PR repairs only one of them, the reviewer reports it.